The key criteria for choosing a Claude model are each settled by a question. Capabilities asks which features and capabilities the application needs. Speed asks how quickly the model must respond within that application. Cost asks what the budget is, and the answer includes both development usage and production usage. All three are weighed before a model is chosen.